**Why the Cowork retention value may belong in two places**

Claude Desktop relies on a single managed source at a time for its check that deletes inactive local Cowork tasks. Because of this, a retention period placed only in Claude Code's managed settings may not be the one the app reads. In a Claude Enterprise organization with the HIPAA configuration applied, the administrator should ask whether server-managed settings are also in use, since the deletion check reads them. If they are, an Owner needs to add the same key there: `cleanupPeriodDays`.